**Q: When are Claude in Chrome local sessions missing from the Compliance API? Does user deletion remove them?**

**A:** A local session is a conversation that ran on the user's machine, in the extension's classic side panel or from a scheduled shortcut, which is a saved prompt that runs on a schedule. Claude in Chrome's local sessions aren't captured in two situations: while HIPAA readiness is enabled for the organization, and while zero data retention (ZDR) is in effect for those sessions.

User deletion doesn't remove them. Once captured, a local session stays when the user deletes the conversation or the scheduled shortcut that started it. Captured sessions come from the local session endpoints with `product_surface` set to `claude_in_chrome`, and they remain subject to local transcript retention.